**What comes back when I retrieve a plugin version? I want to know what I can show on an internal dashboard.**

The Get Plugin Version endpoint of the Claude Plugins API (`GET /v1/organizations/plugins/{plugin_id}/versions/{version}`, Claude Enterprise only) returns a `BetaPluginVersion` object. An example 200 response includes these values:

```json
{
  "id": "pluginver_01KaZmQpRsTuVwXyZ2b4c6d8",
  "created_at": "2026-03-14T09:26:53.589793Z",
  "description": "Reviews pull requests against your team's conventions.",
  "display_name": "Code Review Helper",
  "manifest_version": "1.2.0",
  "plugin_id": "plugin_01JyHfbRkZvD1gW7oTqXc3Ne",
  "reach": "contained",
  "release_notes": "Adds a review checklist for database migrations.",
  "type": "plugin_version"
}
```

That excerpt shows the simple fields. The same example response also has three nested ones: the `components` array, the `content_scan` object and the `created_by` object.